One morning the staff of a regional bank see a new onboarding guide at the front of their organization's shared Claude artifacts. The internal communications lead wants to know when it was put there and whether more people can now read it. The Compliance API feed, `GET /v1/compliance/activities`, logs this as `claude_artifact_organization_pin_updated`: an artifact was pinned so that members see it first among the organization's shared artifacts, or its pin was taken off.

```
GET /v1/compliance/activities?activity_types[]=claude_artifact_organization_pin_updated
```

The activity's `action` is `pinned`, `unpinned` or `unspecified`, `claude_artifact_id` identifies the artifact, and `group_id` names the group the pin is for, absent when it covers the whole organization. On her second question the answer is no, because pinning has no effect on who can open the artifact.